A staffing agency runs a 3 a.m. job that compares its records of keys and buckets with what Anthropic reports. A developer asks whether the job ever needs to be started by hand, or whether the nightly run covers everything.

The nightly run is the regular part of catching up on missed organization webhook events, a beta feature of the Claude API, and once a day is a suitable interval. Three moments call for an additional run:

- right after event types are first added to an endpoint
- once the endpoint recovers from an outage
- after the endpoint has been turned back on

The extra runs matter because Anthropic drops an event when all its retries fail, skips events for a disabled endpoint, and reports neither. Each run confirms that the endpoint's `state` is `enabled` and then checks the resources themselves.